Decoding a token from Okta, an engineer on a library cataloguing assistant sees that its recipient field holds the name of an internal project. Someone picked that label months ago, and now the assistant is meant to use such tokens to reach the Claude API.

In Workload Identity Federation (WIF), the workload gives Anthropic an Okta-signed JWT and receives a short-lived access token. The recipient field is the `aud` (audience) claim, and Anthropic validates it against one fixed value:

```
https://api.anthropic.com
```

A label of the team's choosing does not satisfy that check. The fix is made on the Okta custom authorization server: set its audience to `https://api.anthropic.com`, so that the access tokens it issues carry that `aud` claim. The same string appears as `audience` in the `match` block of Anthropic's example federation rule for Okta.